The people who do a piece of work best are the ones who should write down how they do it, and that written account becomes the skill for the process. The eval's test set has a similar origin, since it should come from real work the team has done. Both recommendations appear in the third starting step of "The AI investment firm," a guide from Anthropic.